**`attribution.sessionUrl` (Claude Code setting)**

`attribution.sessionUrl` is a Boolean, `true` by default, that decides whether Claude Code tells Claude to add the claude.ai session link to commits and pull requests made from a cloud or Remote Control session. It covers two forms of the link: a `Claude-Session` trailer on commits and a URL in pull request descriptions. The key is valid in any settings file, and `false` omits the link.

```json
{
  "attribution": {
    "sessionUrl": false
  }
}
```